**Q: We turned on `--min-idle`, and our hook exited non-zero while booting a standby runner. I assumed some session would be marked Failed, but I can't find one. Did the error get lost?**

No session is involved, so none can fail. In Claude Code self-hosted environments, in public beta for Team and Enterprise plans, a pre-warming request asks the `spawn-runner` hook to boot a standby runner ahead of any specific session. When the hook exits non-zero on such a request, the orchestrator (the process that polls Anthropic for spawn requests and runs the hook) records the exit only in its local log, so look there. The server requests the spawn again after the `--expected-spawn-seconds` lease expires.